**I figured /setup-zoom-mcp stops after picking MCP or REST and leaves permissions for me to work out. Is that how it ends?**

It goes further than that. The `/setup-zoom-mcp` workflow in the partner-built Zoom plugin, found in Anthropic's knowledge-work-plugins repository, has five steps, and the last two come after the MCP and REST steps. Step four tells Claude to "Call out auth, scope, and client capability constraints," so limits tied to authentication, scopes, and what the client can do get named in the plan. Step five tells Claude to "End with a minimal proof-of-concept sequence," meaning the plan closes with a small ordered set of actions for trying the approach out.